`getChatClient()` is the method of the main `client` object in the Zoom Video SDK for Web that returns the chat client, the object carrying chat methods such as `sendToAll`, `send` and `getHistory`. The chat guide in the partner-built Zoom plugin for Claude calls it after the session has been joined:

```javascript
// Get chat client after joining session
const chatClient = client.getChatClient();
```